**Our repo's sandbox `allowRead` entries worked until IT rolled out managed settings for Claude Code with a `denyRead` line. Are the two related?**

They can be. Claude Code may exclude a repository's `sandbox.filesystem.allowRead` entries (paths re-opened for sandboxed reads) when managed settings, or settings passed with `--settings`, contain a read deny such as a `denyRead` entry. Certain other keys in those two places have the same effect.

Your own configuration can trigger a partial version of this. If your user settings hold a `sandbox.filesystem.ask` entry, which lists paths awaiting your approval and needs Claude Code v2.1.354 or later, and that entry blocks reads, Claude Code drops some of the repository's `allowRead` entries, for example those at the blocked path or inside it.